One install command with two package names is enough for PHP or Ruby to call Claude Models on Google Cloud (Anthropic managed) through an SDK. A PHP app runs `composer require anthropic-ai/sdk google/auth`, after which its client class is `Anthropic\GoogleCloud\Client`. A Ruby app runs `gem install anthropic googleauth` and works with `Anthropic::GoogleCloudClient`. Neither client has left beta.